Nadia, an operations engineer at a design agency, built an alert that fires whenever a laptop goes a few days without reporting a cleanup of old transcripts, and it fires constantly. The report she watches is Claude Code's `retention_sweep` OpenTelemetry event, and its absence is not a failure on its own.

A machine that works as intended can stay silent for reasons such as these. If nobody starts Claude Code, no sweep runs, and the machine keeps its data until the next launch. If a session stays open, Claude Code still sweeps at most once in that session. If a session exits before the sweep finishes, nothing is emitted, and a sweep that stops on an unexpected error emits nothing either. For signs of trouble, Nadia can watch `error_count` and `files_past_cutoff` in the events that do arrive.